**On-call runbook: a refusal got past server-side fallback**

Use this when a Claude API application with server-side fallback, the option that retries a declined request on another model, receives `stop_reason` equal to `refusal`. It applies to supported models such as `claude-fable-5-1` and `claude-opus-5`. The steps follow the likely causes in order of frequency.

| Step | Look at | What it can tell you |
|---|---|---|
| 1 | `model` | If each model declined, you are holding the refusal of the last one, and this field gives its name. |
| 2 | `stop_details.category` | Server-side fallback never retries certain categories. |
| 3 | The fallback setting | Under `"default"`, some categories come with no recommended model, so the refusal is returned. |
| 4 | `stop_details.recommended_model` | A model name appears here when the fallback model was rate limited or overloaded and so couldn't run. There are other cases in which no fallback runs. |
| 5 | The code path that sent the call | The request may have gone out with no fallback at all. |

**After you find the cause.** Send the request to another model from your own code, but only if the refusal category allows it. Check the category's handling before you resend, especially after step 2, because excluded categories have their own guidance on what to do instead.

**If the response body wasn't saved.** With API tracing in use, the span for the request carries the refusal category and the serving model, which covers steps 1 and 2.

**Escalation.** Reword the request and try again. If it is still declined, contact support and give them the request ID.